The MCP Infrastructure Working Group builds shared infrastructure for the Model Context Protocol project. Among its initial deliverables, it intends to automate group setup and routine repository administration. It also intends to provide shared workflows for hosting, deployment, DNS and supporting resources, a term its scope uses for compute, storage, credentials and other infrastructure MCP needs. Infrastructure for individuals, companies or third-party MCP deployments is out of scope.